Mismatch logging under preserved thinking on the Claude API has two possible inputs: the `input_transformations` entries in responses, or the 400 errors. A mismatch occurs when a replayed thinking block no longer agrees with the system prompt, tools and messages sent before it, on models such as Claude Fable 5.2 or Claude Haiku 5.5. The logging duty does not depend on the value of `prefix_mismatch_behavior`. A harness running `"error"` and a harness running `"drop_block"` both keep a record of mismatches.